"Claude must not run on our top-secret files" is how the access-policies command in the claude-for-msft-365-install plugin phrases the common ask from admins of the Claude for Office add-in. The request is met by keeping the add-in off any open document that has a particular Microsoft Purview sensitivity label. The label is named by an identifier inside a resource of type `open_file`, which may also hold a `description`:

```json
{ "type": "mip_label_guid", "equals": "<guid>" }
```

The complete `access_policies` statement pairs that resource with `"effect": "deny"` and `"action": "addin.access"`.